# From the internal help desk: four tickets about linking cloud accounts

These replies went to colleagues who were linking AWS accounts, Google Cloud projects or Azure subscriptions in Anthropic's Verification Portal for Claude Platform.

**Ticket 1: “It says ‘Admin access needed’.”**
Start with the organization that you're signed in to. If it isn't the one you want to link from, open the portal in the right one. If it is, and your role can link accounts, click **Try again**. Without such a role, hand the job to someone who has it.

**Ticket 2: “There's no Link account button. Can I switch organizations to get one?”**
Please don't. A link made that way can't be moved by you afterward. The message “You have view-only access here” explains the missing button. Ask an admin of all the organizations that are linked to yours in the portal to do the linking, or contact Anthropic support.

**Ticket 3: “I got ‘Account limit reached’ on a new AWS account.”**
Our organization holds the most accounts that it can link on the cloud you selected. The Anthropic account team or Anthropic support is the route to linking more. One special case: if this appears at **Next** while you're granting access again after a failed refresh, tell Anthropic support that the account is already linked.

**Ticket 4: “I've retried ‘This account is already linked somewhere else’ five times.”**
A sixth try won't help, since an account can be linked in just one place at a time. See whether another of our organizations holds the link, then ask the account team or support to move it. The similar Azure message, “Claude usage in this subscription is already linked somewhere else”, does allow one more linking attempt, unless your own customers use Claude through your product. If it repeats, go to the account team.